A pipeline that provisions Claude workspaces for a university's course-planning tools sometimes hits a 503 while registering or linking a bucket. The developer's workaround is to tear everything down and start over.

Rebuilding isn't needed when `error.details.error_code` is `authorization_check_unavailable`. Customer-owned storage with Enterprise Frontier Safeguards (beta) depends on Anthropic's approval, and this code means the approval couldn't be checked at that moment. The Admin API register, activate, and attach requests for External Storage, the bucket registered with Anthropic, can each return it. Nothing changes when they do.

The response includes a `Retry-After` header. She updates the pipeline to read it, wait that number of seconds, and send the identical request again. The related 400 error, `grant_required`, is handled separately, because it reports that the approval doesn't cover the request.